Two otherwise identical Claude API requests, one to Claude Fable 5.2 and one to Claude Sonnet 5.6, do not start from the same setting for steering how much the model thinks. The first runs at `high` unless told otherwise, as Claude Opus 4.6 does. The second runs at `medium`, like Claude Opus 5.6 and Claude Haiku 5.5. The setting with these per-model defaults is the effort parameter.